`extraKnownMarketplaces` is the key in a repository's `.claude/settings.json` under which the repo lists plugin marketplaces. A Claude Code cloud session in an Anthropic-hosted environment doesn't add the marketplaces listed there. The settings file itself is cloned with the repository, but the declared marketplaces are still unavailable in the session. This statement covers Anthropic-hosted environments; self-hosted environments have their own rules for which repository's settings apply.